The **User events** tab of an OAuth app in the Claude Console shows each sign-in from the last 28 days for the Sign in with Claude beta. A sign-in displays its **Connection ID** if it has one; that ID identifies the lasting link between the app and the user's Claude account. With the `openid` scope, the **Identity** field shows the `sub` from the user's ID token claims. The tab is available with the Admin role.